`display_name`, `allowed_hosts` and `path_prefixes` each have a size limit on a Claude Tag Bundle credential. The name can be up to 255 characters. The host list takes 1–100 entries. The path prefix list takes up to 8 entries, each no longer than 128 bytes. In the Claude Tag API (beta, Claude Enterprise organizations only), a request outside these limits returns `400` with no error code.